`ReviewRolePolicy` holds the `review` role's permissions in the CloudFormation template for Enterprise Frontier Safeguards (beta) customer-owned storage on Amazon S3, and `TranscriptsRolePolicy` does the same for `transcripts`. If you build the IAM roles with your own tooling, copy every role's permissions and swap the template's references for your values, including your region and KMS key ARN. Copy each trust policy whole, set its external ID to the value shown by the Claude Console's **Your own tooling** option, and alter nothing else in it.